**Two plugin fields under Cowork. What's the difference?**

One is a total and the other counts unique plugins. In the List User Activity response (`GET /v1/organizations/analytics/users`, Claude Enterprise plan, `read:analytics` scope), `cowork_metrics.plugins_used_count` is the total number of plugin invocations in Cowork sessions, while `cowork_metrics.distinct_plugins_used_count` is how many different plugins were used. Both fields are null as long as Cowork plugin-use metrics are not enabled for your organization. The distinct count has two more caveats: it is approximate in date-range mode (typical error under 2%), and it is null on aggregated rows where a distinct count cannot be computed.